# Design note: a resumable reader for local session transcripts

This note describes a job that reads transcripts from `GET /v1/compliance/apps/sessions/local/{session_id}/messages` in the Claude Compliance API and can resume after an interruption. Local sessions are those that run on users' machines.

**Set the version header in one place.** The HTTP layer attaches `anthropic-version`, set to an available API version, to all requests. Testing one route does not reveal an omission reliably, because only some endpoints, such as the Security posture endpoint, answer with the 400 `anthropic-version: header is required`. An empty or unavailable value fails on every endpoint, and the message repeats it, as in `anthropic-version: "2026-10" is not a valid version`.

**Store the token exactly.** The checkpoint keeps the `next_page` string as received and sends it back as `page`. Both this endpoint and the local session list reject a token that was shortened, modified, issued by another endpoint, or issued under another parent organization. The response is a 400 `invalid_request_error` reading `The page parameter is not a valid cursor for this request.` Recovery means returning the untouched value to the endpoint and session it came from.

**Store its context too.** A messages cursor works only for the session and `order` that produced it, and a mismatch gives the same error. Each checkpoint therefore records the session ID and the `order` value beside the token.

**Record when the walk began.** A walk is one pass through the pages, and its cursors last 24 hours from its start. After that, the 400 message begins `The page cursor has expired.` The job discards the checkpoint and restarts without `page`. The second walk uses the retention boundary current at its own start, so it can return fewer messages: any that passed out of retention meanwhile are omitted.